**Detecting public traffic to an unrestricted gateway**

With no entries in `allow_cidrs`, a Claude apps gateway still notices when it serves a client whose address isn't in a private range such as `10.0.0.0/8` or `fc00::/7`. The request is answered as usual, so this is a signal and not a block. Clients on link-local addresses (`169.254.0.0/16`, `fe80::/10`) don't trigger it, and neither do probes of `/healthz` or `/readyz`. Each gateway process reports the condition a single time, through a warning in its log and an audit event named `access.public_client` that includes the client IP.